A product manager at a language school, Olu, wants quick audience votes and follow-up questionnaires in the school's online classes. He asks whether these corners of the video platform's API are large or small before promising a date.

The tag index in the partner-built Zoom plugin's Meetings API inventory (Anthropic's anthropics/knowledge-work-plugins repository) counts operations for each tag, a group of related endpoints. Polls has 7 operations and Surveys has 3.

Thirteen of the 19 tags have fewer than ten operations each. TSP has 8 and Polls 7, followed by Archiving with 6. In-Meeting Features and Tracking Field have 5 apiece. H323 Devices, Live streaming and SIP Phone each have 4, while Summaries and Surveys have 3. In-Meeting Apps and Templates have 2 each, and PAC has 1. Olu's developers have ten operations to read across his two tags.